On-demand compaction is supported by seven models in the Fable and Mythos families. The feature, a Claude API beta enabled by the `compact-2026-09-04` header, returns a conversation summary when a request includes the `compaction` parameter.

- Fable: `claude-fable-5`, `claude-fable-5-1`, `claude-fable-5-2`
- Mythos: `claude-mythos-preview`, `claude-mythos-5`, `claude-mythos-5-1`, `claude-mythos-5-2`

Several Opus and Sonnet models and `claude-haiku-5-5` support it too.